**I'm about to start the Anthropic application from our vendor's link. What should I get from legal and finance first, and do I need anything personally?**

Ask those teams early, since most answers come from them. The application in Anthropic's Verification Portal, for zero data retention or Enterprise Frontier Safeguards (in beta), needs these items:

- **From you:** a government ID and a selfie, if your identity isn't yet verified in the portal.
- **From legal:** the legal name and addresses; the registration country, number, and date; and the majority owner, with any record of ownership.
- **From finance:** at least one publicly available figure and its source. Revenue, valuation, funding raised, or number of employees all qualify.

Universities and public bodies give somewhat different details.